**Slack organization admin dashboard: adding the Claude app to workspaces**

The Slack organization admin dashboard is where a Slack Org Owner or Org Admin adds the Claude app to individual workspaces during Claude Tag setup on Enterprise Grid. This step follows the organization-wide install and cannot be skipped. Each workspace where people will use Claude still needs the app added before anyone there can invite and mention `@Claude`.